`Claude Log` is the sheet that Claude for Excel keeps as the first tab of a workbook while session logging, the setting that writes conversation summaries into the workbook, is on. Claude adds one row for each exchange, containing the date, a summary of what the user asked, what Claude did, and the result. The sheet is ordinary workbook content. It travels with the file when the file is shared, and turning session logging off does not remove it; it stays until someone deletes it.